Planning one endpoint per internal service works only up to a count of 32. That number is the cap on organization webhook endpoints for a single organization on the Claude API (beta, header `anthropic-beta: webhooks-2026-10-07`), and a `400` is the response to any request that would exceed it. A single endpoint can receive several event types through its `enabled_events` list, such as `external_key.failed` and `external_key.recovered` together.